**Do I need to back up my memory store before dreaming on it?**

*I assumed a dream in Claude Managed Agents rewrites the store in place, and I'm nervous about losing notes my agent depends on.*

It doesn't work in place. A dream, the research-preview job that reorganizes an agent's memory using past session transcripts, never modifies the memory store you pass in. Its results go to a separate output memory store, and your original keeps its entries exactly as they were. You can therefore read through the output before relying on it. If the merged and reorganized entries aren't what you wanted, discard the output store and carry on with the input store.